The test suite of a Ruby seating-chart app for weddings simulates a failing Claude API, and the developer sees each failing call arrive three times. The Anthropic Ruby SDK causes this: its `max_retries` option defaults to 2, so a request that fails with a retryable error is attempted up to three times in all.

To get a single attempt, build the test client with retries turned off. The setting applies to every request made through that client:

```ruby
anthropic = Anthropic::Client.new(max_retries: 0)
```

In production, the call that writes the final seating summary deserves more persistence than the default. The `request_options` argument sets the count for that one call:

```ruby
anthropic.messages.create(
  max_tokens: 1024,
  messages: [{role: "user", content: "Summarize the seating plan."}],
  model: :"claude-opus-5-6",
  request_options: {max_retries: 5}
)
```